An agent with many Agent Skills installed does not read every skill's instructions when it starts up. It takes in just each skill's `name` and `description` and leaves the rest unread. The complete `SKILL.md` file, which holds a skill's instructions, enters the context when the user's task matches that skill's description, and the agent then acts on what the file says. This staged loading, used to manage the agent's context, is called progressive disclosure.